**Anthropic PHP SDK 0.53.0: Organization and Admin API changes**

Version 0.53.0 of the Anthropic PHP SDK, dated 2026-09-30, marked the Organization API endpoints as generally available (GA). It also widened the SDK's Admin API coverage with these additions:

- Claude Enterprise analytics, spend limits, and RBAC (role-based access control) groups and roles
- per-user usage and cost reports in the Admin API analytics
- Plugins and Plugin Marketplaces

The release further allowed a plugin's org-wide installation setting to be removed.